A guardrail that once helped can hold a smarter model back from more creative solutions, and an old prompt may need new wording, so tasks given to AI agents should be retested as models improve. Learning an agent's capabilities in the first place takes experimentation, much as it takes time to assess a person who has just joined a team. Trying a wide range of tasks shows users what the agent can do, how to state a goal, which skill files are needed and which prompts elicit the desired behavior. Both pieces of advice come from Anthropic's June 24, 2026 article "Building effective human-agent teams."